URL source blocks are a feature of Claude's Messages API for supplying images and PDFs. With one, a request references the image or PDF directly through its URL, so the developer does not have to base64-encode the file. Anthropic added URL source blocks for both file types on February 27, 2025.